**Which fields do GitHub and plain git entries take in `strictKnownMarketplaces`? Can `ref` be a commit, or only a branch?**

In Claude Code's managed `strictKnownMarketplaces` allowlist of plugin marketplaces, a `github` entry requires `repo` and a `git` entry requires `url`. Both accept two optional fields. `ref` can be a branch, a tag, or a commit SHA, and `path` is the marketplace file's path in the repository.

```json
{
  "strictKnownMarketplaces": [
    { "source": "github", "repo": "acme-corp/plugins", "ref": "main", "path": ".claude-plugin/marketplace.json" },
    { "source": "git", "url": "https://gitlab.example.com/tools/plugins.git", "ref": "production" }
  ]
}
```

Matching for entries like these is exact and includes the optional fields: the `ref` must equal the user's `ref`, or both must be undefined.